Rania Rahman is building an internal console for a logistics company, and one of its text fields lets colleagues type the experimental Claude capability they want switched on. She wants to warn them when an entry looks malformed, so she needs to know what a normal one looks like.

On the Claude API, that string is a beta feature name, sent in the `anthropic-beta` header or through the SDK's `betas` parameter. Such names typically take the form `feature-name-YYYY-MM-DD`: a hyphenated label followed by a date. The context editing beta is `context-management-2025-06-27`, and `mcp-tunnels-2026-06-22` has the same shape.

```http
anthropic-beta: context-management-2025-06-27
```

Because the pattern is typical and not guaranteed, her check works best as a soft warning. The string to send is always the exact name documented for the feature.